**Decision guide: does refusal handling apply to your deployment on Claude Platform on AWS?**

A classifier refusal is a normal Claude response in which a safety classifier declined the request, so the answer is missing or cut short. On Claude Platform on AWS, three questions settle whether your model and API are listed for it.

*Which API do you call?* Both the Messages API and Managed Agents are covered. Classifier refusals have status Available in the Messages API and status Beta in Managed Agents. They are always on in both.

*Which model do you use?* The Messages API list on Claude Platform on AWS names nine models: Claude Fable 5.2, Claude Fable 5.1, Claude Fable 5, Claude Opus 5.6, Claude Opus 5.5, Claude Opus 5, Claude Sonnet 5.6, Claude Sonnet 5.5 and Claude Haiku 5.5. The Managed Agents beta on this platform covers exactly those nine, so moving a workload between the two APIs does not change model coverage. Claude Mythos models are absent from both lists.

*Are you comparing against another cloud?* For Managed Agents, the comparison is short. Setting aside the Claude API itself, Claude Platform on AWS is the one cloud platform with a Managed Agents entry for classifier refusals. Amazon Bedrock, Amazon Bedrock (bedrock-runtime), the two Claude Models on Google Cloud platforms and the two Microsoft Foundry hosting options show the Messages API alone.

If your model is among the nine, check `stop_reason` for `refusal` in Messages API responses before reading the content.